**Stopping a runner orchestrator without cutting off work**

Ingrid, an infrastructure engineer, redeploys the machine that orchestrates her company's self-hosted Claude Code runners several times a week. Her deploy tool sends the process a termination signal, and she wants work already underway to get time to finish.

Claude Code 2.1.299 (October 14, 2026) added the `--shutdown-drain-sec` flag to `claude self-hosted-runner orchestrator`. On SIGTERM, the orchestrator stops polling and gives the poll in flight and any running spawn hooks up to that many seconds to finish.

```bash
claude self-hosted-runner orchestrator --shutdown-drain-sec 30
```

With Ingrid's chosen value of 30, a SIGTERM ends further polling, and the current poll and running spawn hooks have at most 30 seconds to complete. The number is an upper bound, so she picks one that covers how long her spawn hooks usually take.